**Q: Where should the cache breakpoint go when my Claude API request ends with a one-turn `clear_at` reminder?**

On the user turn just before it. A `role: "system"` message with `clear_at: "next_user_message"` (beta `mid-conversation-system-clear-at-2026-08-21`) renders for one turn and is not cache-eligible, so attaching `cache_control` to it gets the request rejected with a 400 error. Mark the last content block of the preceding user message and keep the reminder itself unmarked:

```json
{"role": "user", "content": [
  {"type": "text", "text": "Run the next check.", "cache_control": {"type": "ephemeral"}}
]},
{"role": "system", "content": "Report failures first.", "clear_at": "next_user_message"}
```

Check any helper that marks the final message, since here that message is the reminder.